**Recognizing work that belongs in a script**

Some tasks given to Claude have a shape that ordinary code expresses well: repeat a lookup, compare the answer with a limit, keep the exceptions. Programmatic tool calling on the Claude API serves such tasks by letting Claude write Python that calls the developer's tools in a code execution container (tool version `code_execution_20260120` or later).

*Repetition* is the first sign. Checking budget compliance for 20 employees in the traditional way takes 20 model round trips and drags thousands of expense line items through the context. One script can perform every lookup and hand back just the people over their limits, leaving Claude a few lines to consider where there had been hundreds of kilobytes.

*Dependence between steps* is the second. A script can call tools serially or in a loop without Claude being sampled in between, choose its next action from an intermediate result, prepare inputs beforehand, and clean up outputs afterward.

*Research over many steps* is the third. BrowseComp and DeepSearchQA are agentic search benchmarks for multistep web research and complex information retrieval. On benchmarks such as these, layering programmatic tool calling over basic search tools used 24 percent fewer input tokens and improved performance by 11 percent on average.

The feature is not confined to the supported Opus and Sonnet models. It also runs on claude-haiku-5-5, on claude-fable-5-2, claude-fable-5-1 and claude-fable-5, and on claude-mythos-5-2, claude-mythos-5-1, claude-mythos-5 and claude-mythos-preview.